When a project's SDK has no type for the two shapes below, the installed version probably predates async tools, the Claude Messages API feature for answering a slow tool call first and delivering its result later.

```json
{ "type": "wait_20261101", "name": "wait" }
```

```json
{ "type": "tool_result", "tool_use_id": "toolu_01", "content": "Started job 12.", "status": "running" }
```

The first is the wait tool's entry in `tools`, and the second is a result with a `status` field. Types for both ship in the latest Anthropic SDK version.